`DELETE /v1/organizations/plugins/{plugin_id}/installation_settings/{target}` in the Claude Enterprise Plugins API returns `404` when the named target holds no installation setting of its own. An installation setting is the value that controls who can use an organization-owned plugin, held by the organization or by a group. The `404` also covers the `organization` target of a plugin that already inherits its marketplace's default, since such a plugin has no organization-wide setting of its own to remove.